**Worked example: one MCP sampling exchange in protocol version 2026-07-28**

Sampling lets a Model Context Protocol (MCP) server get a language model generation through the client. It is deprecated as of `2026-07-28` and new implementations SHOULD NOT adopt it, but existing code follows the exchange below.

First, the client announces support. A client that supports sampling MUST declare the `sampling` capability on each request:

```json
{
  "_meta": {
    "io.modelcontextprotocol/clientCapabilities": {
      "sampling": {}
    }
  }
}
```

While processing that request, the server finds it needs a model's answer. It sends back an `InputRequiredResult`, and the `inputRequests` of that result holds a `sampling/createMessage` request:

```json
{
  "method": "sampling/createMessage",
  "params": {
    "messages": [
      {
        "role": "user",
        "content": {
          "type": "text",
          "text": "What is the capital of France?"
        }
      }
    ],
    "temperature": 0.1,
    "systemPrompt": "You are a helpful assistant.",
    "maxTokens": 100
  }
}
```

Each entry in `messages` pairs a `role` with `content`. Alongside `temperature`, `systemPrompt` and `maxTokens`, the `params` can also carry `modelPreferences`.

The client obtains the generation and then retries its original request, placing the result inside `inputResponses`:

```json
{
  "role": "assistant",
  "content": {
    "type": "text",
    "text": "The capital of France is Paris."
  },
  "model": "claude-3-sonnet-20240307",
  "stopReason": "endTurn"
}
```

Four fields come back: `role`, `content`, `model` and `stopReason`. The retried request must declare the `sampling` capability too, since the declaration belongs on every request and not only on the first.